Two copies of the secure shell program live on a backend developer's Linux workstation: the one that came with the system and one she compiled herself last year. When she opens a remote server from Claude Desktop, she can't tell which copy is in use.

For SSH remote sessions, Claude Desktop runs the first `ssh` it finds on the user's `PATH`, the list of folders the system searches for programs. Whichever of her two copies comes first in that list is the one the app picks. On macOS and Linux, the app can also run `/usr/bin/ssh` in certain cases, for instance when the first `ssh` is a script. Both behaviors hold only while no installation is pinned. An administrator who sets `sshClientPath` (Claude Desktop 1.46388.1 or later) to the absolute path of an `ssh` program fixes the choice.